The `/commit` and `/commit-push-pr` commands for Git workflows in Claude Code are provided by an official plugin called commit-commands. In the quick reference that maps codebase signals to plugins, the claude-automation-recommender skill (part of the claude-code-setup plugin) pairs the signal "Git commits" with this plugin, so it is the suggestion for projects that show that signal.